Scripts bundled in a skill's `scripts/` directory have three benefits, according to the skill-development skill in Anthropic's plugin-dev toolkit for Claude Code plugins: they are token efficient, they are deterministic, and they may be executed without being loaded into context. The guidance attaches a caveat. Claude may still need to read a script in order to patch it or to make adjustments specific to the environment it runs in.